**Is all the text between tool calls returned in `text` blocks?**

*I log every `text` block from my Claude Opus 5.6 agent and assumed that gave me its complete running commentary.*

It gives you only the short part. Claude Opus 5.6 sorts text between tool calls by length:

- **A sentence or two:** stays in `text` blocks, so your log has it.
- **Anything longer:** counts as a progress update and is hidden by default.

Progress updates are hidden because `thinking` blocks come back empty by default, and the same default hides the model's reasoning. To get summaries, set the `display` field of `thinking`. The value `"summarized"` covers progress updates and reasoning mixed together. The beta value `"updates"` covers only progress updates and requires the `thinking-display-updates-2026-08-18` beta header.